**Search, get, and resolve tools for DHS data**

Two search tools, two get tools, and one resolve tool sit alongside the `list_dhs_*` tools in a Claude marketplace integration for household survey indicators. Grouped by the verb that opens each name, they are:

```
search_dhs_indicators_by_text
search_dhs_indicator_data
get_dhs_indicator_profile
get_dhs_data_availability
resolve_dhs_filters
```

The `dhs` in each name refers to The Demographic and Health Surveys (DHS) Program, whose public aggregate-indicator API the integration lets AI tools query. All five tools come with the Demographic and Health Surveys MCP, a Model Context Protocol integration.